At a staff meeting, a newsroom editor named Aisha proposes that AI agents become part of how the whole desk operates. A reporter asks, "We already use AI every day, so what would actually be different?" Aisha finds she has no clear answer.

That gap is addressed by "Building Effective Human Agent Teams (Beta)", a short course on Claude Academy. By the end of it, learners should be able to explain how work changes when a team moves from single-player AI to multiplayer AI. Single-player AI is what the reporters have now: they ask AI to help complete tasks and it serves as an assistant. Multiplayer AI looks more like building a human-agent team. Aisha can take the 5 lessons, 45 minutes in total, before the next meeting and return prepared to describe the change to her desk.